**Q: Is there any training on Claude Code that I can send to my developers? No budget for it, unfortunately.**

There is, and it costs nothing. "Claude Code in Action" is a free course on Claude Code, and your developers can find it at anthropic.skilljar.com/claude-code-in-action. Anthropic's Claude Code communications kit, the set of announcements and tips meant for admins rolling out the product, lists the course among its verified links. If your team also wants reference material to go with the course, the Claude Code docs are at code.claude.com/docs, and installation is covered in the quickstart at code.claude.com/docs/en/quickstart.